**Swift is already on my machine. Am I right that the Swift LSP plugin for Claude Code doesn't need a separate language server download?**

Yes, that's correct. The Swift LSP plugin for Claude Code relies on SourceKit-LSP, Apple's language server for Swift, and SourceKit-LSP comes bundled with the Swift toolchain. The plugin's listing in the Claude plugin marketplace says that no separate installation is required beyond having Swift installed on your system. The one condition is Swift itself: a machine without it needs Swift installed first, through Xcode on macOS or from swift.org on Linux, and SourceKit-LSP comes with that toolchain.